**Q: To avoid messing with sessions, I just call my `generatePKCE()` helper again in the Zoom OAuth callback. That should work the same, shouldn't it?**

It won't. The helper produces a new random `code_verifier` each time, and that new value will not match the original `code_challenge`, the hash you sent to Zoom in the authorization request. The Zoom plugin's PKCE guide in Anthropic's knowledge-work-plugins repository names this as a common mistake. Your callback has to retrieve the original verifier that was stored before the redirect, for example from the session:

```javascript
// Wrong: generates a new verifier
app.get('/callback', async (req, res) => {
  const { code_challenge } = generatePKCE();
});

// Correct: retrieves the original verifier
app.get('/callback', async (req, res) => {
  const code_verifier = req.session.pkce_verifier;
});
```